A developer-tools lead rolled out an AI assistant months ago, yet only a few engineers use it daily. He is curious what made usage spread at other companies.

At CRED, the Indian fintech company, adoption of Claude had two inflection points, and both were model releases. Anthropic's customer story says the release of Claude Sonnet 3.7 significantly improved instruction handling and reasoning capabilities. The launch of Claude Sonnet 4.0 then delivered the performance CRED needed. In the team's words: "With Claude Sonnet 4.0's enhanced ability to follow instructions and act with precision, we've seen both broader adoption and deeper usage." Broader and deeper are two separate measures: how widely the tool was taken up across the development team, and how far its use went. The lead can look at both in his own team and note which model version his engineers tried.